Create, update, delete, describe, load, query and search are the seven verbs that begin the resource tool names in one Claude marketplace connector: `create_resource`, `update_resource`, `delete_resource`, `describe_resource`, `load_resource`, `query_resources` and `search_resource`. Reports get two verbs, describe and query, in `describe_report` and `query_report`. All nine tools belong to the Productive connector, built for the Productive agency management platform.